# How to turn on Chat and Cowork unified for a Claude Team organization

Chat and Cowork unified is the Team plan setting for the unified Claude experience, in which one conversation starts as a chat and moves into an Anthropic-managed Cowork cloud session when it has to run code or handle files.

**Check whether it is already on.** New Team organizations have it on by default. For eligible existing organizations it turned on by default on December 1, 2026, but any earlier decision by an owner (on, off, or "Keep disabled") was left in place. Organizations with zero data retention (ZDR) were outside that date, and the experience isn't available to them yet.

**Check the prerequisite.** Cloud code execution and file creation has to be on. Cowork and Cowork in the cloud are not required. Where Cloud code execution and file creation was off on December 1, 2026, nothing turned on. Before the organization's deprecation date, enabling that setting starts the unified experience immediately, unless an owner has switched Chat and Cowork unified off.

**Turn it on.**

1. Sign in to Claude as an Owner or Primary Owner.
2. Open Organization settings > Capabilities and turn on Chat and Cowork unified. It applies to the whole organization.
3. Tell members who don't see the change right away to refresh the Claude app.

**Look at scheduled tasks afterward.** A scheduled task in the cloud may pause for approval, or may finish without tools set to Always ask (the policy formerly called Needs approval). Scheduled tasks on a member's computer do the same once Claude Desktop is up to date, with Claude Code routines as the exception.